A partner at a small advisory firm watches the same slow jobs eat her staff's weeks, and she wonders whether an AI agent could take a first pass without someone designing one from a blank page. Anthropic addressed that starting point on May 5, 2026, when it announced in the Claude changelog ten ready-to-run agent templates for financial services. The idea, as Anthropic put it, is that firms "can now start from a working agent for some of the most time-consuming work in financial services." A template here is an agent that already runs, so the partner's firm begins with something functional. She would look through the ten, which include agents for pitchbooks, KYC screening and month-end close, and pick the one closest to the work that costs her staff the most hours.